Finding out what a custom role permits in a Claude Enterprise (claude.ai) organization takes one Admin API read, made to `GET /v1/organizations/rbac_roles/{rbac_role_id}/permissions`. For the role itself, drop the final path segment and call `GET /v1/organizations/rbac_roles/{rbac_role_id}`. The organization's set of roles comes from `GET /v1/organizations/rbac_roles`. These custom-role endpoints are read-only.